# Tightening a cap mid-run: a scenario in Claude Managed Agents

Budget updates in Claude Managed Agents (beta, header `managed-agents-2026-04-01`) work downward as well as upward. A session budget is a hard ceiling on list cost, which is what the session consumes priced at public list rates. The ceiling is the `max_list_cost` field, and a session update can replace it with a smaller number.

Suppose a session was created with a cap of `"2000"` ($20) and the task turns out to be small. The session object carries both `budget` and `usage` (`Budget` and `Usage` in C# and Go), and `usage.list_cost` reports 310 cents consumed. The owner wants a $5 ceiling. With a Python SDK `client` and the existing `session`:

```python
updated_session = client.beta.sessions.update(
    session.id,
    budget={
        "type": "limit",
        "max_list_cost": {"amount": "500", "currency": "USD"},
    },
)
print(updated_session.budget.max_list_cost.amount)  # 500
```

The amount is a string of US cents, so `"500"` means $5. The update passes because 500 exceeds what the session has consumed. A cap of `"300"` would fail, as would a cap exactly equal to the consumed cost, with a 400 error:

`budget.max_list_cost must be greater than the session's consumed list cost`

The floor matters more once a session pauses with the stop reason `budget_reached`. The request that crossed the cap ran to completion, so `usage.list_cost` reads at the cap or slightly beyond it. If this session pauses reporting 503 cents, `"501"` is above the old cap but below the spend. Even `"503"` is unsafe, because the reported number is rounded and the check uses the exact cost, which can be a fraction higher. Start from `usage.list_cost` and add at least one cent, giving `"504"` or more.